**`tool_use_rewritten` and the copy-first fix**

`tool_use_rewritten` (kind `blocks_modified`) is the preserved thinking break on the Claude API caused by re-encoding or normalizing an old `tool_use.input` on replay. Input normalizers and `to_dict` on tool calls are the code to inspect. The fix is to echo the input exactly as received and normalize only a copy for execution. In this Python sketch, `block` is a received `tool_use` block, and `normalize` and `run_tool` are the app's own functions:

```python
import copy

args = normalize(copy.deepcopy(block["input"]))
result = run_tool(args)
# block["input"] is replayed untouched
```